The dashboards for a container-image scanner still carry thresholds from its Claude Mythos 5 days: expected spend per scan, typical response time, and a reasoning depth chosen after tests last year. The model ID now reads `claude-mythos-5-2`, and the developer is ready to close the ticket.

Three tasks remain. First, re-run the effort sweep, which means trying the different effort levels on the scanner's own evaluations to find the right one for Claude Mythos 5.2. Second, set new baselines for cost and latency. Prices alone have moved: $8 USD input and $40 USD output per million tokens, against $10 and $50 on Claude Mythos 5, with cache reads at $0.20 against $1.

Third, review what was carried over. System prompts, skills and other instructions written for earlier models should be checked before they are treated as settled on Claude Mythos 5.2.